**A conversation about automating Claude Tag**

*Developer:* I want to script our Slack setup for Claude Tag. What exactly am I configuring?

*Administrator:* Claude Tag is Claude working as a teammate in Slack. What Claude can use in a channel or workspace comes from a Claude Tag Bundle, which is a named set of access such as connectors and repositories.

*Developer:* Which scopes does my Enterprise Admin API key need?

*Administrator:* The Claude Tag API has two. `read:claude_tag` shows the Slack settings and the Bundles. `write:claude_tag` sets up and removes channels, changes settings, and attaches or detaches Bundles. It also edits a Bundle's instructions, repositories, plugins, credentials, and domains.

*Developer:* Do those also let me adjust Claude Code managed settings?

*Administrator:* Those belong to the Claude Code Managed Settings API, which is in beta. `read:claude_code_managed_settings` tells you whether settings apply organization-wide or by group, the group order, each group's settings, and everyone else's defaults. `write:claude_code_managed_settings` changes the mode and order, creates, replaces, and deletes group settings, and sets, replaces, and clears the defaults. That pair reaches only the organization where the key is created.

*Developer:* You're an organization owner. Can you create the key?

*Administrator:* Not with these scopes. An organization owner may select Compliance API scopes alone, on a key for their own organization. We need to ask the primary owner, who can select any scope.